**Q: How do I sort Claude for Government Analytics API results? I want them oldest first.**

Use `order_by=time` with `order=asc`. Sorting by `time` works for both usage and cost, but it takes effect only with `time_bucket_width`, the parameter that splits rows by UTC day (`1d`) or hour (`1h`):

```text
starting_at=2026-10-01T00:00:00Z&ending_at=2026-11-01T00:00:00Z&time_bucket_width=1d&order_by=time&order=asc
```

The other `order_by` values depend on the path. For token usage on `/usage`, they are `total_tokens` (the default), `output_tokens`, `uncached_input_tokens`, and `requests`. For estimated cost on `/cost`, the value is `amount`. The `order` parameter is `desc` by default or `asc`, so a usage request with neither parameter lists the rows with the most total tokens first. The Analytics API is in beta.